**Inspecting a Word document visually**

To analyze how a Word file looks, Claude can be instructed to turn its pages into pictures by way of a PDF. A `soffice` command makes the PDF:

```bash
soffice --headless --convert-to pdf document.docx
```

Next, `pdftoppm` renders the PDF pages as JPEGs named like `page-1.jpg`, `page-2.jpg` and so on:

```bash
pdftoppm -jpeg -r 150 document.pdf page
```

This two-step procedure comes from the DOCX skill that Anthropic shows as an example in "How to create Skills: Key steps, limitations, and examples," published November 19, 2025. A skill is a set of custom instructions that extends Claude's capabilities for a specific task.